A moving company's quote tool builds each Claude request from two pieces: the customer's inventory and addresses, then a long pricing rulebook that rarely changes. The developer wants to stop paying full price to process the rulebook for every quote.

Prompt caching on the Claude Messages API does this, provided the prompt is arranged as a static prefix followed by a varying suffix. First, swap the order so the rulebook sits at the beginning, where cached content performs best. Second, set the cache breakpoint, the marker up to which content is cached, on the rulebook's final block:

```json
"cache_control": {"type": "ephemeral"}
```

The breakpoint belongs on the last block that stays identical across requests, which is the end of the prefix. Do not put it on the varying block holding the inventory, the date or the incoming message, since that block differs in each request and will not match.